An agent on a Claude 4.5 model may think before answering even though its developer never configured a thinking budget. In Managed Agents this is expected: for Claude 4.5 models the service enables manual, budget-based thinking itself. The size of that budget is fixed and cannot be raised or lowered by the developer. Picking a budget yourself with `budget_tokens` is the extended thinking feature, and it is limited to the Messages API.